# Questions and answers about the Concentriq LS plugin for Claude

**Which images can Claude reach through the plugin?**
Only those that the user can already access. The plugin's Claude marketplace listing states that it respects existing Concentriq permissions, and that Claude works only with images the user already has access to.

**What is a tool in this setting?**
A tool is a named operation that the plugin makes available to Claude when Claude is connected to Concentriq LS.

**Which tools deal with the images themselves?**
There are five: `list_images`, `get_image_metadata`, `get_image_region`, `get_associated_image` and `get_viewer_urls`. The last of these is named for viewer URLs, and it is the only one of the five without the word "image" in its name.

**Does the plugin have anything for embeddings?**
Yes, four tools are named for them. They are `list_embeddings_models`, `estimate_embeddings_job`, `get_embeddings_job_status` and `get_image_embedding_details`. Going by their names, they concern the embeddings models, an estimate for a job, the status of a job, and the embedding details of an image.

**Which tools are named for analyses?**
The pair is `get_ias_analysis` and `list_ias_analyses`. The first uses the singular "analysis" and the second the plural "analyses".

**Which tools are named for search status, the user guide and notifications?**
The Concentriq LS plugin provides one for each: `get_search_status`, `get_user_guide_url` and `get_user_notification_settings`. All three begin with `get_`.